A Claude Tag admin who can't delete a particular Bundle in claude.ai, even though the Claude Tag API still edits it, may be looking at a Bundle applied to channels by name. The mechanism for that is a channel rule, and deleting such a Bundle is reserved for an organization owner. For API changes (the API is in beta, for Claude Enterprise organizations only), the rule is no obstacle, just like attachment to Slack defaults, workspaces, channels, or group direct messages.